The head of client services at an investment firm watched her specialists spend their mornings on password resets and statement requests, leaving little time for the harder questions they were hired to answer. She wondered whether any company had actually freed its staff from that load. Anthropic's customer case study on Intercom reports that Intercom had already seen AI elevate the role of support teams, enabling them to focus on strategic work instead of repetitive tasks. The mechanism is Fin, Intercom's Claude-powered AI agent, which handles routine inquiries. Fundrise, a real estate investment platform, is the example given: within three months of implementing Fin it automated over 50% of its total support volume, and its Investor Relations team could focus on complex investment strategy questions rather than routine password resets or account statement queries.